# Code review: a Python session monitor moving to self-hosted Claude Managed Agents

This function labels sessions for a dashboard. It was written for the hosted Claude Managed Agents service and is about to run against a self-hosted server.

```python
def label(session):
    if session.status == "rescheduling":
        return "retrying"
    return session.status.upper()
```

**The first branch is dead code.** A self-hosted server never reports `rescheduling`. Sessions remain `running` throughout their retries, so the dashboard would never show "retrying". Take the signal from events: look for a `session.error` event whose `retry_status` has the type `retrying`. Ports of this monitor should use `retryStatus` in Java and PHP, and `RetryStatus` in C# and Go.

**The last line assumes a string.** An agent on a self-hosted server can be paused. During the pause, the `status` of its open sessions is an object, so check the type before calling a string method on it. (The field is `Status` in C# and Go.) The dashboard should make the pause visible, because new sessions, messages, and tool confirmations for that agent return a `400` error until the pause ends.

**The caller needs handling for slow lists.** A monitor that lists sessions to feed this function can hit a timeout under load. The server holds a list request for as long as 60 seconds and then answers with a `529` error. Read the `retry-after-ms` header and wait that long before retrying. Ask for smaller pages, or send fewer requests at once, to lighten the load.

**Webhooks can't refresh the dashboard.** None are sent by a self-hosted server. Follow sessions on the event stream, and have workers poll for their work.